A sales director who has never programmed doubts that someone like her could build a working system for her team, and she asks for a real precedent. Anthropic's customer story about Spring.new, a platform that uses Claude on Google Cloud's Vertex AI to build applications from natural language prompts, gives one. An SVP of investor relations at a bank, who had never coded before, independently built a competitive sales system for his 20 sales representatives. He got 90% complete before needing minimal assistance with final integrations. Spring.new CEO Amitay Gilboa said of him, "This is a person that’s the furthest away from technology in the organization." The example shows both how far the SVP got alone and the point at which he needed help.